A landscaping franchise sends each client a cost spreadsheet and a printable PDF plan. Head office has also packaged dozens of regional planting guides for its agent, and the developer worries about hitting a ceiling.

Skills in Claude Managed Agents cover both parts. The prebuilt skills are `xlsx`, `docx`, `pptx` and `pdf`, and each suits a job that produces that kind of artifact. This agent makes spreadsheets and PDFs, so `xlsx` and `pdf` go in its agent config. `docx` and `pptx` become relevant only if Word documents or slide decks join the deliverables.

Each regional guide is added as a custom skill, identified by its `skill_id`. A session supports up to 500 skills, with prebuilt and custom counted together. Two prebuilt skills therefore leave room for 498 custom ones, far more than the franchise has written.